**Two lines per message in raw curl output**

Streaming a Claude Managed Agents session with `curl -N` (beta header `managed-agents-2026-04-01`) prints messages in pairs of lines: a label naming what happened, then a JSON payload with the details. The payload is where an identifier starting with `sevt_` shows up, which marks it as a session event ID. In server-sent events (SSE) terms, the label is the `event:` line and the payload is the `data:` line.

```
event: agent.message
data: {"type":"agent.message","id":"sevt_...","content":[{"type":"text","text":"I'll review..."}],"processed_at":"..."}
```